Cost forecasts at a film subtitle-editing service went wrong the week it moved from `claude-opus-4-6` to `claude-opus-4-8`. The scripts had not changed, and the forecasts still relied on a table of script sizes recorded before the move.

The table is out of date because of the tokenizer, the component that turns text into tokens. Claude 4.7 and later models and Claude Mythos Preview use a newer one, and the same input text produces approximately 30 percent more tokens than on earlier models such as `claude-opus-4-6`. Scaling the table by a flat 30 percent is unreliable, since the exact increase depends on the content and workload shape.

Token counting gives fresh numbers when it is run against the model that will serve the requests. In the Python SDK:

```python
client = anthropic.Anthropic()

response = client.messages.count_tokens(
    model="claude-opus-4-8",
    messages=[{"role": "user", "content": "Shorten this subtitle to one line."}],
)
print(response.json())
```